**Q: I heard every design playground has to show the component on both a light and a dark background, no exceptions. True?**

Not quite, because the instruction carries a condition. The design-playground template of the playground skill, in the Playground plugin from the GitHub repository anthropics/claude-plugins-official, tells Claude: "Show the preview on both light and dark backgrounds if relevant. Include a context toggle." Light and dark previews are therefore asked for when they are relevant to the design in question, and the template does not make them an unconditional rule. The preview here is the live rendering of the component or layout that the user is adjusting, and the template also asks Claude to include a context toggle with it.